**How an MCP server ends a tool call that needed extra input**

After a client has retried a tool call with everything the server asked for, the server stops asking and delivers the tool's output. Its response uses the JSON-RPC id of the retry, not the id of the first attempt, and includes the output as a `content` array of items such as text, along with `"isError": false`. What tells the client that this is the final content is `resultType` set to `"complete"`, as laid out for ephemeral (stateless) tools in Model Context Protocol SEP-2322, created 2026-02-03 and now a historical record of the accepted design.

```json
"result": {
  "resultType": "complete",
  "content": [{ "type": "text", "text": "..." }],
  "isError": false
}
```